Business objectives, rather than vanity metrics, should decide what sits at the top of a marketing dashboard. Each number is meant to appear as a trend across time instead of a single snapshot, and with comparison context: prior period, target and benchmark. Grouping follows either the funnel stage or the business question being answered. These recommendations are dashboard design principles from the `/performance-report` skill of the marketing plugin in Anthropic's anthropics/knowledge-work-plugins repository.